To remind the model of what has happened so far, a catering company's developer writes a recap by hand, "customer wanted 40 lunches, menu lookup done", and sends it in a newly built request after each action.

An agentic loop on the Claude Messages API, which repeatedly runs tools and returns their results, needs no such recap. The code keeps a single `messages` list and adds to it, so every request carries the whole prior context: what the user first asked, what Claude replied along the way, and each tool result so far. In the Python SDK:

```python
messages = [{"role": "user", "content": "Plan 40 lunches for Friday."}]

# in each pass, after running the requested tools:
messages.append({"role": "assistant", "content": response.content})
messages.append({"role": "user", "content": tool_results})
response = client.messages.create(
    model="claude-opus-5-6", max_tokens=1024, tools=tools, messages=messages,
)
```

`tool_results` is the list of `tool_result` blocks that answer Claude's latest tool requests.